# How to bring an existing memory store under Terraform

A memory store, the container that holds an agent's memories, may already exist before any configuration describes it. The Anthropic Terraform provider can adopt it as an `anthropic_beta_memory_store` resource.

**1. Get the store's ID.** Every memory store has a unique ID of the form `memstore_...`. The resource exposes it as the read-only `id` attribute, and the same value is used to attach the store to a session.

**2. Import by that ID.** Replace the placeholder with the memory store ID:

```shell
terraform import anthropic_beta_memory_store.example_beta_memory_store '<memory_store_id>'
```

Here `anthropic_beta_memory_store.example_beta_memory_store` is the address of the resource in the configuration.

**3. Know what protects the store.** Destroying or replacing the resource deletes the memory store. The Boolean `deletion_protection` argument guards against this: it defaults to `true`, and while it is `true` Terraform refuses to do either. Removal therefore takes two stages. Set `deletion_protection` to `false` and apply that change first, and only then destroy or replace the store.

**4. Add beta values if needed.** The resource always sends `agent-memory-2026-07-22` in the `anthropic-beta` header, together with the provider's own `betas`. The resource's optional `betas` argument, a list of strings, adds further values to that header. An edit that touches only this list is applied as an in-place update.

**5. Recover from a rejected beta value.** Should the API stop accepting one of the values, correct the `betas` list and run:

```shell
terraform apply -refresh=false
```